**Onboarding FAQ: Claude in Chrome on a Team or Enterprise plan**

**What is it?** Claude in Chrome is an extension for Google Chrome through which Claude reads, clicks, and navigates websites with you. Other Chromium-based browsers and mobile devices aren't supported.

**Who decides whether I can use it?** On Team and Enterprise plans, the organization's admin controls whether the extension is enabled. If installation fails or you can't use the extension, the admin is the person to contact.

**Can Claude visit any website?** That depends on your admin's settings. An admin can use allowlists and blocklists to restrict the websites that Claude is allowed to access.

**Why does installation require `unlimitedStorage`?** It is one of the permissions you have to grant to install and use the extension. With it, Claude can hold more data locally than Chrome's normal limits for extensions permit, for example the complex instructions for a detailed workflow.

**Do I have to explain how our everyday tools work?** For popular platforms including Gmail, Google Docs, Google Calendar, Slack, and GitHub, Claude already has built-in knowledge of how to navigate. Detailed step-by-step directions aren't needed for simple commands such as "update the doc" or "schedule a meeting."

**Where should a new user begin?** The extension offers contextual suggestions, meaning suggested prompts and helpful tips that are based on the website you're visiting. They provide a starting point when you haven't decided what to ask.

**Is it risk-free?** No. It has safety classifiers, but it acts on websites on your behalf and is still risky.